The developer of a smart-aquarium controller wrote his own "dose fertilizer" function for the agent. In trials, some of the agent's built-in tool calls stopped and waited for a yes, yet his dosing function fired each time without asking.

Managed Agents (beta) treats the two kinds of tool differently. A call to a tool in the agent toolset, under the `auto` permission policy (`BetaManagedAgentsAutoPolicy` in the C# SDK), can pause for the developer's approval. A custom tool, defined with `BetaManagedAgentsCustomToolParams`, runs without approval unless it has a `PermissionPolicy` of its own. The policy placed in the toolset's `DefaultConfig` therefore did nothing for the dosing function. The fix is to set `PermissionPolicy` on the custom tool's own definition. The application answers paused calls from the loop that reads the session's streamed events.